# Decision Guide: Choosing the Event for a Hookify Rule

Every rule for Anthropic's hookify plugin must set `event`, the field that names the hook event it triggers on. The writing-hookify-rules skill allows five values. Start from the behavior you want to catch.

**Is it a shell command?** Use `bash`, which covers Bash tool commands. The skill's common patterns are `rm\s+-rf`, `dd\s+if=` and `mkfs` for dangerous commands, `sudo\s+` and `su\s+` for privilege escalation, and `chmod\s+777` and `chown\s+root` for permission issues. The `|` character combines them, as in `sudo\s+|rm\s+-rf|chmod\s+777`.

**Is it a change to a file?** Use `file`, which covers the Edit, Write and MultiEdit tools. Typical patterns fall into four groups: debug code (`console\.log\(`, `debugger`, `print\(`), security risks (`eval\(`, `innerHTML\s*=`, `dangerouslySetInnerHTML`), sensitive files (`\.env$`, `credentials`, `\.pem$`) and generated files (`node_modules/`, `dist/`, `build/`).

**Is it a step that should happen before work ends?** Use `stop`, which matches when the agent wants to stop. It suits reminders about required steps, completion checklists and process enforcement. The skill's example sets `pattern: .*` and asks for verification that tests were run, the build succeeded and documentation was updated.

**Is it something the user types?** Use `prompt`, which fires when the user submits a prompt and matches its content. The skill labels this type advanced. Its example shows a production deployment checklist when this condition holds:

```yaml
conditions:
  - field: user_prompt
    operator: contains
    pattern: deploy to production
```

**Does it apply to every event?** Use `all`.